**How a Claude Code subagent loads and returns**

Subagents in Claude Code put only a small part of themselves into the main session: their name, description and tool list load at session start. The body of the subagent file never enters the parent conversation at all. Claude calls a subagent through the Agent tool, passing it a prompt string, and the subagent works in its own fresh context window. What comes back to the main session is the subagent's final message, often the aggregated result of many subtasks, plus metadata. Anthropic described this in "Steering Claude Code" on June 18, 2026.